**Where can I run an agent that remembers user preferences between sessions? List of platforms, please.**

The feature you want is memory stores, part of the Claude Managed Agents API. Four platforms offer it, each in beta and each for all models:

- Claude API
- Amazon Bedrock
- Claude Platform on AWS
- Claude Models on Google Cloud (Anthropic managed)

The platforms differ in a few details. Amazon Bedrock takes the `managed-agents-2026-04-01` beta header on memory store requests, while the other three take `agent-memory-2026-07-22`. A Bedrock agent reaches its store through memory tools that the service runs instead of a mounted directory. Sessions on self-hosted environments can't use memory stores on Claude Platform on AWS or on Claude Models on Google Cloud (Anthropic managed).